**`--verify` (MCP Inspector CLI)**

`--verify` is used with `--method skills/list` or `--method skills/get` in the Model Context Protocol (MCP) Inspector CLI. It runs the SEP-2640 conformance, digest and frontmatter checks and writes one JSON report per skill on stdout. Three exit codes separate the failures: `7` for a violation, `8` when the read bounds stopped the run before every skill was checked, and `13` when `skills/list` returned no skills to check. The read bounds are set with `--skill-catalog-max-skills` and `--skill-catalog-max-bytes`.